# Reply to a change request: "allow `0.0.0.0/0` on the tunnel proxy"

Hi Dana,

I can't approve this one as written, but the MCP server that you need can still be allowed.

Your ticket shows that `mcp-proxy`, the proxy in our Claude Enterprise MCP tunnel stack, logs `IP validation failed` for the new server. That check is the proxy's protection against server-side request forgery. Putting `0.0.0.0/0` in `upstream.allowed_ips` removes the protection, and so does `disable_ip_validation`, your fallback suggestion. Validation stays on.

The check failed because, by default, the proxy connects only to `10.0.0.0/8`, `172.16.0.0/12` and `192.168.0.0/16`. Your server's address sits in our Kubernetes Service range, `100.64.12.0/22`, which is outside RFC 1918. I confirmed that the address is legitimate, which is the condition for allowing it at all. We add the narrowest range that covers it.

A custom list takes the place of all three default ranges. Our existing servers use `10.0.0.0/8` and `192.168.0.0/16`, so both go back in:

```yaml
gateway:
  config:
    upstream:
      allowed_ips:
        - 10.0.0.0/8
        - 192.168.0.0/16
        - 100.64.12.0/22
```

We deploy with Helm, so the lines are indented under `gateway.config` in `values.yaml`. Merge them into the `gateway` and `upstream` keys that the file already has. When a key appears twice, Helm keeps only its last block and prints no warning. The lab install runs on Docker Compose, and there the `upstream` block belongs at the top level of `config/mcp-proxy.yaml`, again without a second `upstream` key.

Both installs are running, so apply the change on each after editing. Send the revised diff and I'll sign off.

Ilse